Marisol runs operations for a dental supply distributor. An old desktop inventory program has no API, and her developer, Kwame, wants Claude to look at the screen, click and type in it. He already reaches the machine over VNC.

The fit is the computer toolset in the Anthropic Python SDK, used through the SDK's beta interface. `computer_toolset_20260801` is a single `tools[]` entry that gives the model a family of desktop tools such as `screenshot`, `left_click` and `type`. The SDK's identifiers call these tools *members*.

No desktop driver ships with the SDK. Kwame subclasses `BetaAbstractComputerToolset20260801` and implements the tools his backend supports. His VNC client works as that backend, and so would a remote-desktop API or xdotool.

```py
from anthropic.tools.computer import BetaAbstractComputerToolset20260801

class MyDesktop(BetaAbstractComputerToolset20260801):
    def __init__(self, backend, **options):
        super().__init__(**options)
        self.backend = backend  # the VNC client
```